**Could Anthropic trust my AKS cluster itself rather than our Entra tenant?**

Yes. An Azure Kubernetes Service (AKS) pod can present its Kubernetes-projected service account token straight to Anthropic and leave out the Microsoft Entra exchange. That is the Workload Identity Federation (WIF) with Kubernetes flow for the Claude API.

What changes is the issuer you register. On the direct path, you register the AKS cluster's OpenID Connect (OIDC) issuer with Anthropic, since it signs the projected token. On the Entra-mediated path, you register your Entra tenant instead, and the pod must first trade the projected token for an Entra-issued one through a `client_credentials` grant. Both are options for AKS pods, so match the registered issuer to whichever token the pod will send.